Before quoting a percentage about how people use AI agents, a business reporter needs to tell her editor how much data stands behind it, when it was collected and who sorted it.

For Anthropic's study of Claude Cowork usage, published as "How people are using Claude Cowork," the answers are specific. Anthropic sampled 1.2 million anonymized and aggregated Cowork sessions. They came from more than 600,000 organizations and were gathered between May 11 and 31, 2026. An automated system, not human reviewers, classified the sessions into a taxonomy, or fixed classification scheme, of 20 categories of work. Each percentage in the study, such as 33.4% for business process and operations, is therefore a category's share of those sampled sessions. Anthropic cautions that any classifier could have errors, which is a caveat she can pass along to her editor.